Marcus, a mechanical engineer filing his first invention write-up, has a draft finished but doubts it. Does it explain the problem well? Is anything missing? He wants a structured opinion before submitting it.

The Lightbringer plugin for Claude, a patent and invention management plugin from the Claude marketplace, can run Lightbringer's patent-analysis suite on an invention disclosure, the written description of an invention. According to the listing, the suite returns structured feedback on three things: clarity, problem framing, and completeness. Those match Marcus's worries about whether the text reads clearly, states the problem properly, and leaves gaps. With his Lightbringer organisation connected, he asks Claude to run the analysis on his disclosure; the plugin's tool list includes `get_invention_feedback`. He can then update the disclosure from the same chat.